**Decision guide: choosing a Zoom app type and the skills to build it**

These questions follow the Marketplace Publishing & ISV Guide, a use case of the general skill in the partner-built Zoom plugin (anthropics/knowledge-work-plugins). The guide deals with multi-tenant apps for the Zoom App Marketplace, multiple customer accounts and app review.

**Who will use the app?**

- If it is an internal tool for your organization only, the type is Account-level (Private).
- If individual users are the audience of a user-facing app, the type is User-managed (Public).
- If it is an enterprise tool that organization admins install, the type is Admin-managed (Public).

**Will it be published on the Marketplace?** If so, the app must be created as a Public app, which leaves the second and third options.

**What are you working on?** The guide names three plugin skills as needed.

*Configuring the app* belongs to the general skill.

*Calling the API for different customers* belongs to zoom-rest-api. The guide's example wraps calls in a class constructed with an account ID:

```javascript
const client = new ZoomAPIClient('customer_account_id');
```

Every request made by such a client first fetches a valid token for its account. It then calls `https://api.zoom.us/v2` followed by the endpoint, sending an `Authorization: Bearer` header with the token and `Content-Type: application/json`.

*Handling events per customer* belongs to the webhooks skill. The example handler checks the signature before doing anything else and answers 401 on failure. Only then does it pick out the customer:

```javascript
if (!verifyWebhookSignature(req)) {
  return res.status(401).send('Invalid signature');
}
const { event, payload } = req.body;
const accountId = payload.account_id;
```

The value of `payload.account_id` decides which customer the event is routed to.